**A guide told me to click Connect on my tunneled MCP server's card, and there's no such button. Which URL should the credential be for?**

Your card is probably showing **Needs vault**, which the Claude Console's **Create session** dialog box can display in place of **Connect**. In that case, go to **Credential vaults** and add a vault holding a credential for the URL on the card's **Resolves to** line, such as `https://wiki.abcd1234.tunnel.anthropic.com/mcp`.

Check first whether the server authenticates callers at all. For an MCP server that requires no authentication, you can ignore whichever label appears, **Connect** or **Needs vault**. This applies to Claude Managed Agents sessions that use MCP tunnels, the research preview feature that routes traffic to MCP servers in your private network.